Holding every needed `aws-external-anthropic` action is not enough to call Claude Platform on AWS. Anthropic receives a JWT that the gateway obtains from AWS STS while acting as the caller, so the caller must be allowed to perform that exchange. This applies to SigV4 and API key authentication equally. The two required actions are `sts:GetWebIdentityToken` and `sts:TagGetWebIdentityToken`; if one is absent, the request ends in a 403 `permission_error` that states which action was denied.